**My MCP webhook subscription's refresh came back with `deliveryStatus.throttled`. Is that how I tell the server to slow down?**

No, it runs the other way and only informs you. In the MCP Events extension (SEP-3415, created 2026-10-05, Final), a webhook subscription lives under a TTL that the client refreshes. A server that rate-limits its own outbound webhook deliveries reports that on the next refresh, through `deliveryStatus.throttled` and `retryAfterMs`. The SEP describes this as a visibility hint for the client and explicitly not as a backpressure mechanism. That revision of the extension has no protocol-level flow control at all.